**Where do I find MCP servers beyond the official examples?**

*The seven reference servers are fine, but none of them matches what I need. Is there a directory of what other people have built?*

Go to the MCP Registry at registry.modelcontextprotocol.io. It lists Model Context Protocol (MCP) servers published by companies and by community members.

The Registry serves a different purpose from the two GitHub repositories you may have come across. `modelcontextprotocol/servers` holds the current official reference servers, which demonstrate core MCP features and SDK usage. `modelcontextprotocol/servers-archived` holds unmaintained examples kept for historical reference only. For servers from companies and the community, the MCP Registry is the place to look.